Looking through a project folder, a tech lead wants to be able to tell at a glance what each Claude Code behavior rule does without opening it. The hookify plugin in anthropics/claude-plugins-official supports this through its naming convention. Every rule is one file, named on this pattern:

```
.claude/hookify.{rule-name}.local.md
```

The `/hookify` command sets three requirements for the rule name. It uses kebab-case (lowercase words joined by hyphens), it is descriptive, and it starts with an action verb: block, warn, prevent or require. The command's own examples are `block-dangerous-rm`, `warn-console-log` and `require-tests-before-stop`. A rule named `warn-console-log` therefore lives in `.claude/hookify.warn-console-log.local.md`, and the lead can read both the action and the target from the file name.